# Loud and quiet failures: leftover `betas` on Models calls in Python, PHP, and Ruby

An upgrade to the Claude SDK versions for API version `2026-10-21` takes the `betas` argument away from the non-beta Models methods, the calls that list or retrieve Claude models. That argument carried beta names for the `anthropic-beta` header. Beta headers now go through identically named methods on the beta client. Forgetting this change looks different in each language, which affects how you find the mistake.

| SDK | Old call | Result after the upgrade |
|---|---|---|
| Python | `client.models.list(betas=[beta])` | `TypeError`, also flagged by a type checker |
| PHP | `$client->models->list(betas: [$beta])` | `Error: Unknown named parameter $betas` |
| Ruby | `client.models.list(betas: [beta])` | No exception, and no `anthropic-beta` header |

The `retrieve` method behaves like `list` in all three SDKs.

Python and PHP stop at the faulty line. Ruby accepts the keyword without complaint, so a test that only checks for exceptions still passes. Search Ruby code for `betas:` on `client.models`.

The repaired calls:

```python
page = client.beta.models.list(betas=[beta])
```

```php
$page = $client->beta->models->list(betas: [$beta]);
```

```ruby
page = client.beta.models.list(betas: [beta])
```

Three follow-up checks apply. The beta methods return `BetaModelInfo` where the non-beta ones return `ModelInfo`, and in Ruby those classes are `Anthropic::Beta::BetaModelInfo` and `Anthropic::ModelInfo`. Python's `anthropic.types.ModelListParams` has lost its `betas` key. PHP has a second trap for code that stays on `$client->models`: when arguments are passed by position to `retrieve()` or `list()`, `workspaceID` and `requestOptions` each sit one place earlier than before.